`parent_task_id` on `SDKTaskStartedMessage` holds the `task_id` of the subagent that launched a task, which lets a TypeScript Agent SDK app group tasks under their launcher. Claude Code sets it on subagent, Bash and Monitor tasks, and it requires v0.3.292 or later. The field is absent when the main thread launched the task, when Claude Code no longer tracks the parent, or when a teammate or an agent inside a workflow launched it. The parent can be a foreground task or one that already ended, so treat an unrecognized ID as no parent.

```typescript
const parent =
  message.parent_task_id && knownTasks.has(message.parent_task_id)
    ? message.parent_task_id
    : undefined;
```